A data-flow diagram for an event-planning assistant has two boxes on the Anthropic side: the requests sent to Claude for each business client, and the record that the company creates for each client and references by ID. The developer is about to shade both boxes as "not kept" for eligible clients.

The second box shouldn't be shaded. Those records are user profiles, and zero data retention (ZDR) offered to end customers on Claude Platform doesn't cover the user profiles themselves. ZDR determines data retention for requests: on the models that your terms cover, eligible end customers' requests get ZDR, and other end customers' requests get standard retention.

Label the diagram accordingly, with ZDR on eligible clients' requests and the user profiles marked as outside it. Having a user profile also doesn't make an end customer eligible, so eligibility is checked separately.